A bioinformatics core manager had pointed every analyst's work at a folder on a larger drive and assumed everything the program kept had moved there too. Then he noticed the hidden folder in each home directory was still being used and wondered whether the change had failed.

It hadn't. In the Claude Science desktop app, now closed since Claude Science moved into Claude, two folders play different roles. The default data folder (`~/.claude-science/`, or `%USERPROFILE%\.claude-science\` on Windows) always holds sign-in tokens and the shared package environment, whatever data directory is configured. The data directory, which holds conversations, artifacts and workspace files, is that same default folder unless another one is set. Setting a separate data directory therefore leaves the tokens and package environment in the default folder, exactly where he saw them.